Lena, a finance analyst, has been asked to oversee spend caps across all the teams in her agency that use Claude for Government. She cannot open the portal where those caps are set, and she is about to ask the owner of her own organization to raise her role.

That request would not get her in. Spend caps are set in the tenant admin portal, which only tenant administrators can open, and the list of tenant administrators is separate from roles held inside an organization. To get tenant-level access in Claude for Government, Lena asks an existing tenant administrator to add her on the Admins page of the tenant admin portal, the page that controls who has access to that portal. Once she is on the list, she can open the portal, including its Billing page if that tab is available to her tenant.